**Q: I expected one IAM permission per endpoint, but my counts of permissions and routes don't line up. Did I miss some?**

The counts aren't meant to match. Claude Models on Google Cloud (Anthropic managed) has 74 permissions covering 118 routes. Every route needs one permission, but a single permission can authorize several routes. `skills.get` covers four of them:

```
GET /v1/skills/{skill_id}
GET /v1/skills/{skill_id}/versions
GET /v1/skills/{skill_id}/versions/{version}
GET /v1/skills/{skill_id}/versions/{version}/content
```

By contrast, `messages.create` authorizes only `POST /v1/messages`. If you're mapping routes for your own organization, note that some of the 118 might not be available to it. Check feature support to see which features your organization has.